Support staff at a ferry operator report an odd split: timetable-planning sessions opened last week keep working, but every attempt to open a new one returns a 400.

One cause of this pattern in Claude Managed Agents (beta) is a custom tool whose name begins with `ant__`. A new session is refused with a 400 when such a tool is on any of these:

- the session's own agent, after any overrides;
- an agent in its roster, the agents it delegates to as coordinator;
- an agent in `workflows.predefined_agents`, the list available to dynamic workflow runs.

Existing sessions go on, which explains last week's survivors. The developer checks all three places and fixes the offending agent with an `agents.update()` that sends `tools` with no `ant__` name, the only kind of update that such an agent accepts.